Tasks complete, latency per task, tokens per task and model calls per task are four of the five figures kept for a multi-agent system as it stands before being moved toward one loop. The fifth is how far the score moved between reps, meaning repeated runs of the eval. In Anthropic's single-agent-loop-kit these figures are entered in the Evals part of `skill/templates/PLAN.md`, under the variant named `baseline`.